**I log every request in a turn. Can I roll back to an older resumption token when the newest response gives me nothing usable?**

Yes. In the Resumable Messages beta on the Claude API (header `resumption-2026-10-08`), this is the retry option for an unfinished turn. Take an earlier resuming request from your log and send it again with the token and the blocks it carried. Throw away the responses that came after it.

Say requests A, B and C made up the turn, B was a resuming request, and C's response has no token you can use. You can resend B and discard the responses from there on.

Two cautions apply. The rollback works only until that earlier token expires, and server tools can run again on the retry.